**`AUTHRET_OVERTIME`, `AUTHRET_NETWORKISSUE`, `AUTHRET_CLIENT_INCOMPATIBLE`**

These three names are `AuthResult` values that Zoom Windows SDK authentication can return, as tabulated in the Zoom plugin's Windows authentication guide. `AUTHRET_OVERTIME` is code 4, a request timeout, and the advice is to check the network. `AUTHRET_NETWORKISSUE` is code 5, a network problem, and the advice is to check the firewall or internet connection. `AUTHRET_CLIENT_INCOMPATIBLE` is code 7, an SDK version mismatch, and the advice is to update the SDK.